An architect designing a hotel room-pricing agent wants it to ration its effort over long competitor-research loops. She can deploy anywhere, and she wonders whether some cloud offers this capability at a more mature stage or through a different API.

The capability is task budgets, an advisory token allowance for a full agentic loop. Its status does not vary by host. Every platform that offers it does so through the Messages API, marked Beta:

- the Claude API
- Claude Platform on AWS
- Claude Models on Google Cloud (Anthropic managed)
- Claude Models on Google Cloud (Google managed)
- Microsoft Foundry (hosted on Anthropic)
- Microsoft Foundry (hosted on Azure)

She sets `output_config.task_budget` and sends the required `task-budgets-2026-03-13` beta header. What does change between platforms is which models are supported, so her hosting choice turns on the model she wants. Claude Managed Agents does not offer task budgets.